**The Google Cloud address for a flagged message**

Hana runs platform operations at a logistics firm that uses Claude through a Google Cloud project. She has the ID of a flagged message and needs to know where to send the request to read it.

The endpoint is Get Review Item, part of the beta Compliance API, which returns a message that Anthropic flagged for her organization to review, with its request and response. On Google Cloud (Anthropic managed), it is called at this URL:

```
https://claude.googleapis.com/v1/projects/$ANTHROPIC_GOOGLE_CLOUD_PROJECT/locations/global/claudeOrganization/invoke/v1/compliance/review/items/$ITEM_ID
```

The host is `claude.googleapis.com`. After her project come `locations/global` and `claudeOrganization/invoke`, followed by the ordinary path `/v1/compliance/review/items/{item_id}`. Hana fills in two values: `ANTHROPIC_GOOGLE_CLOUD_PROJECT` for her project and `ITEM_ID` for the message ID, such as `msg_...`. She then sends a GET request with a Google access token as the bearer credential.